**Thinking on Claude Platform: status, platforms and ZDR**

Thinking is a stable feature of Claude Platform on each of these platforms:

* Claude API
* Amazon Bedrock
* Amazon Bedrock (bedrock-runtime)
* Claude Platform on AWS
* Claude Models on Google Cloud (Anthropic managed)
* Claude Models on Google Cloud (Google managed)
* Microsoft Foundry

The feature is eligible for ZDR (zero data retention), although restrictions apply to Covered Models.